Steph Soderborg, of Anthropic's product strategy and operations team, estimated that combing through, analyzing, and synthesizing a week of enterprise customer issue reports herself would have taken at least a week of full-time work, or would never have gotten done. With Claude Tag, which brings Claude into Slack, she took a few minutes to shape her request and Claude worked in the background. Her estimate appears in Anthropic's August 28, 2026 article.